Delegating the operational layer is one of the Scale-stage challenges in Anthropic's Founder's Playbook. The guide says Launch-stage work was creating the systems, while Scale-stage work is maturing them until they are fully trustworthy and then actually trusting them. It gives two warnings. Handing off too much, too fast, especially to AI-automated systems, means critical decisions get made without crucial context that only the founder can provide. Holding on too long can turn the founder into a bottleneck.